Priyanka is a freelance developer whose Python research agent gets used in short bursts by a small publishing client and then sits untouched for days. She wants to hand the client a web address, she does not want a machine running through the quiet stretches, and she has no interest in looking after servers.

For a Claude Agent SDK agent, the Claude Cookbook guide "Hosting your agent" (May 22, 2026) puts this need at tier 2, Modal. Modal is a managed serverless host, chosen when you want a URL and scale-to-zero without managing infrastructure. It takes over two hosting jobs: spawning a container when work arrives, and lifecycle, which means killing idle containers and restarting crashed ones. Routing requests and persisting sessions are not among the jobs delegated to Modal. Priyanka deploys the same container image and HTTP interface that the Docker tier uses.